One plain virtual machine hosts a theatre group's box-office assistant, built on a self-hosted Claude Managed Agents server with Docker Compose. The server has to log in to HashiCorp Vault, but nothing on that machine refreshes a token.

That rules out `secret_store.token_file`, which is the path of a file with a Vault token that another process, such as Vault Agent, keeps current. The AppRole method suits this host. It requires `secret_store.approle.role_id`, the ID of the role that the server logs in as, and `secret_store.approle.secret_id_file`, the path of a file with the role's `secret_id`.

```yaml
secret_store:
  type: hashicorp_vault
  prefix: box-office/
  address: https://vault.example.com
  approle:
    role_id: your-role-id
    secret_id_file: /run/secrets/vault-secret-id
```

`secret_store.approle.mount_path` says where Vault mounts the AppRole login method and defaults to `approle`. These settings apply only with `secret_store.type: hashicorp_vault`, and exactly one login method can be set.